The "retired" label on a Claude model comes with exceptions, because such a model may still be available on other cloud platforms. Four models in Anthropic's pricing carry it. Claude Opus 4.1 remains on Claude Models on Google Cloud (Google managed) and on Bedrock. Claude Opus 4 and Claude Sonnet 4 each remain on Claude Models on Google Cloud (Google managed). Claude Sonnet 4.5 remains on Amazon Bedrock (`bedrock-runtime`). The exception differs per model, so one retired model's availability says nothing about another's.